To spot declined requests, a game studio's quest-writing tool searches Claude's reply for apologetic phrases. The developer wants a structured signal, plus whatever is needed to retry cheaply on another model.

The response's `stop_details` field supplies both. A request was refused when `stop_details` exists and its `type` is `"refusal"`. With fallback credit, a beta Claude API feature, the same object can hold `fallback_credit_token`, which gets a retry on another model billed at cache read prices. The token may be missing, so test it before building any retry that relies on it.

In Python, for a `response` from `client.beta.messages.create` sent with `betas=["fallback-credit-2026-07-01"]` and the original `messages`:

```python
details = response.stop_details
if details and details.type == "refusal":
    token = details.fallback_credit_token
    attempts = []
    if token:
        attempts.append((messages, token))
```

Without a token, this code queues no token-based attempt.